**Q: I'm new to data work, and "data quality" sounds vague to me. What does Anthropic's `/explore-data` skill actually count as quality?**

It breaks quality into four areas. The `/explore-data` skill, a dataset-profiling command in the data analyst plugin of Anthropic's knowledge-work-plugins GitHub repository, has a Quality Assessment Framework made up of a completeness score, consistency checks, accuracy indicators, and a timeliness assessment.

The completeness score rates each column by how much of it is non-null. Consistency checks look for things such as mixed formats or foreign keys with no parent record. Accuracy indicators are red flags such as placeholder or impossible values. The timeliness assessment asks about the last update, the expected update frequency, load lag, and gaps in the time series.